**I set Claude Tag to "Full access" for guests, yet in our Slack Connect channel with a partner it can't reach our repos or remember anything. What gives?**

`Full access` doesn't lift the limits in Slack Connect channels, which are channels shared with another company. Whether `How should Claude work in channels with guests` is `Channel only` or `Full access`, Claude Tag answers there with limited access: it has no memory, skills, repositories, or workspace search. It also inherits nothing from the workspace or the organization, with one exception: an access bundle attached specifically for Slack Connect channels. The behavior you're seeing is by design, and switching between the two options won't change it.